**Shelters send their sites in five different styles**

Animal shelters join a pet adoption aggregator by emailing their web address. Some include the scheme, one adds a port, and a volunteer wrote patterns with asterisks. Passing them along unchanged gets the agent's configuration rejected.

The `allowed_domains` and `blocked_domains` lists of `web_search` and `web_fetch` in Claude Managed Agents (beta header `managed-agents-2026-04-01`) take plain hostnames:

| Received | Problem | Send |
| --- | --- | --- |
| `https://example.com` | scheme | `example.com` |
| `example.com:443` | port | `example.com` |
| `*.example.com` | wildcard | `example.com` |
| `example.com/*` | path, on `web_fetch` | `example.com` |
| `example.com/` | none, a single trailing `/` is ignored | either form |

Format violations return a 400 `invalid_request_error`. Dropping the wildcard loses no subdomains, since a listed domain already covers them. The intake code should reduce each address to its hostname before creating or updating the agent. Paths are accepted only on `web_search` domains.